**Q: What memory does the agent get in Ship Your First Managed Agent, and why doesn't my open session see it?**

In Part 3 of Anthropic's workshop, the prompt `give it memory` has Claude Code create two memory stores on Claude Managed Agents and mount both into the session. The first is team history, which is read-only and seeded from the `memory-seed/` folder. The second is the agent's notebook, which is read-write and starts empty. Your open session doesn't see them because memory attaches when a session is created. Start a new session and run the incident again to use the stores.